A team that wants Claude to answer questions about billing or subscriptions inside its channels needs Stripe connected to Claude Tag. Once that connection is in place, such questions can go to Claude in every channel that has the connector turned on. The feature that provides this is the Claude Tag Stripe connector, one of the services an admin can add from the **Claude's connectors** tab.